Game developer Hiro keeps typing "don't hand this off to the planning helper" at the start of his Claude Code sessions. He would prefer a setting to a repeated request.

The helper is a subagent, which Claude starts with the Agent tool, and Claude Code can block that with a permission rule. An `Agent(AgentName)` deny rule matches one subagent by name and stops Claude from starting it with the Agent tool. For Hiro that is `Agent(Plan)`, and a custom subagent works the same way, as in `Agent(my-custom-agent)`:

```json
{
  "permissions": {
    "deny": ["Agent(Plan)"]
  }
}
```

If he wants a wider block, a bare `Agent` deny rule, written as `"deny": ["Agent"]`, stops Claude from using the Agent tool to start the built-in subagents or his custom subagents.